**My Claude Code setup uses an API key. Can I run ultrareview with that?**

No. Ultrareview, the research-preview cloud code review started with `/code-review ultra`, runs as a cloud session on Anthropic's infrastructure, and for that reason it requires authentication with a claude.ai account.

To move from an API key to a claude.ai sign-in, follow these steps in order:

1. Unset `ANTHROPIC_API_KEY`, along with any other credential that takes priority over a `/login` sign-in.
2. Restart Claude Code.
3. Run `/login` and sign in with your claude.ai account.

Step 1 matters because a credential with higher priority would otherwise be used in place of your `/login` sign-in.